**Can a Managed Agents server share a key vault with other workloads?**

It shouldn't. Azure grants a role over a whole key vault rather than over a name prefix, so a self-hosted Claude Managed Agents deployment gets a key vault of its own, and that key vault must use Azure role-based access control. Authentication goes through Microsoft Entra ID, matching what the server does for Microsoft Foundry. Once the key vault exists, put its URL in the server's settings file under the `azure_key_vault` type:

```yaml
secret_store: {type: azure_key_vault, vault_url: https://my-vault.vault.azure.net, prefix: cma-server-prod--}
```